After an analysis of her team's database server, a release engineer looks for changes she can merge that would move risky code behind the login step. She finds none. The Early Reachability Audit in the Claude Security plugin for Claude Code outputs a ranked audit inventory and its findings, with proven traces. It does not output gates or patches.

The reason lies in the kind of code it maps: sensitive or complex paths reachable before authentication, without victim interaction, or before a protocol transition. Much of that code is used, must stay early-reachable, and can only be audited, not moved. The authentication code itself, for example, counts as pre-authentication code. The ranking tells her team where that audit effort goes first, and the traces show how each path is reached.